**Brief and pilot**

The brief is the Code Modernization plugin's written plan, laid out phase by phase. The user approves it, and the plugin's commands never build anything before that happens, so `brief` serves as a human approval gate. A pilot, in the same vocabulary, is the first small unit built end to end. Its lessons are written down before the rest of the work is attempted.